A platform engineer is building a self-service portal where product teams pick an AWS region for their Claude calls from a dropdown. A checkbox reads "route directly to this region, no profile," and the engineer must decide when to gray it out.

The Messages API on Claude in Amazon Bedrock (`bedrock-mantle`) is available in 27 AWS regions. All 27 offer the Global endpoint type, which routes dynamically across available regions. Direct single-region routing without an inference profile (a profile routes across several regions within a geography) is marked "In-region only" and exists in seven:

- `us-east-1` (N. Virginia)
- `us-east-2` (Ohio)
- `us-west-2` (Oregon)
- `eu-west-1` (Ireland)
- `eu-north-1` (Stockholm)
- `ap-northeast-1` (Tokyo)
- `ap-southeast-4` (Melbourne)

The checkbox stays disabled for the other twenty regions.